**Q: Is it enough for the teacher plan to describe what early finishers should do, or does k12-lesson-differentiation expect more?**

A description alone falls short. In the math reference of Anthropic's k12-lesson-differentiation skill, the early-finisher task is called the anchor activity, and "an anchor activity that exists only as a plan description is a failure." The activity has to be written in student-facing form, stored in `shared.anchor_activity`, and printed on all three worksheets (below, at and above level) as well as appearing in the teacher plan. Its content matters too: the reference defines it as a standard-aligned task and says it is not busywork. The anchor activity is one of the four elements that rule R5 requires in every differentiated lesson.